`validate_archive` and `validate_repository` are the two validation methods on `client.organization.plugin_marketplaces` in the Anthropic Python SDK. The first sends POST /v1/organizations/plugin_marketplaces/validate_archive, and the second sends POST /v1/organizations/plugin_marketplaces/validate_repository. Their input is given entirely as keyword parameters (`**params`), and neither path contains a marketplace ID. The return type is identical for both: a `PluginMarketplaceValidationReport`. Here `client` stands for the SDK client.

```python
report = client.organization.plugin_marketplaces.validate_archive(**params)
report = client.organization.plugin_marketplaces.validate_repository(**params)
```